**Raising code grader results by tightening the prompt**

A code grader in a Claude prompt evaluation looks for output that contains only the requested format, without explanations, and that parses successfully. One way to get better results from it is to state those expectations directly in the prompt being tested. Lines such as "Respond only with Python, JSON, or a plain Regex" and "Do not add any comments or commentary or explanation" are examples of making the prompt instructions more specific.